An office manager at an architecture firm wants Claude to round up his unread messages, and he wonders whether he has to copy them into the chat by hand. In Claude Cowork he does not. The message sweep, a topic-grouped roundup of unread messages with reply drafts, works through connectors, which let Claude work directly with his systems. He adds one connector for each tool he wants Claude to use. A sweep that covers Slack, Teams and Gmail needs each of those tools connected, with the Microsoft 365 connector covering Teams chats and Outlook threads. He stays in control of the permissions and access that those connectors have.